**Q: A colleague told me Haiku 4.5 is tucked away under "More models" in Claude. I'm on Max and can't find it in Cowork. Am I looking in the wrong place?**

You're looking in the right menu, but your colleague's tip is out of date. As of October 29, 2026, Claude Haiku 4.5 can no longer be selected under "More models," the entry in the model selector that shows additional options. That holds for the Free, Pro, and Max plans in chat, Claude Cowork, and Claude Design, and it includes Claude Desktop and Claude Mobile.

Claude Haiku 5.5 is the model that replaced it there. If your colleague is on a Team or Enterprise plan, that could explain the difference, since the removal didn't affect those plans.